An insurance-claims intake agent must be paid for through a cloud vendor's bill, so the developer is comparing partner clouds and has pasted Anthropic's $0.08 USD per session-hour into every column of the comparison.

The comparison is shorter than expected. Among partner-operated cloud platforms, Claude Managed Agents is available only on Amazon Bedrock; it is not offered on the others.

The pasted figure is also wrong for that column. On Amazon Bedrock, AWS bills the sessions, and the Claude Managed Agents rates that Anthropic publishes do not apply. The developer should clear Anthropic's token and runtime numbers from the Bedrock estimate and base it on what AWS charges.

Claude Platform on AWS is a different arrangement: there, session token and runtime charges convert to Claude Consumption Units at the standard rate.